The Help Center covers how to move or download projects that remain from claude.ai/design, the separate Claude Design site that Anthropic closed on December 14, 2026. Those projects need to be moved or downloaded before they are deleted. Anthropic's changelog entry announcing that Claude Design is built into Claude points anyone who still has such projects to the Help Center.